**Need to run something Zoom-related on a Linux box with no display. Any official examples?**

Two, one per SDK, going by the official Zoom sample list in the Zoom plugin of Anthropic's `knowledge-work-plugins` repository. On the Meeting SDK side there is `zoom/meetingsdk-headless-linux-sample`, a headless Linux bot that comes with Docker. Headless here means it runs without a graphical display. On the Video SDK side there is `zoom/videosdk-linux-raw-recording-sample`, which demonstrates Linux headless raw data capture. A meeting bot points you to the first repository, and raw data capture with the Video SDK points you to the second.